**Q: rbac_groups list only returned 20 groups. We have way more. Is that a hard cap?**

No, 20 is just the default page size. The Claude API's List RBAC Groups endpoint, `GET /v1/organizations/rbac_groups`, takes an optional `limit` query parameter that sets how many items come back per page. If you omit it, `limit` is `20`. You can set it to any number from `1` to `1000`.

```bash
curl "https://api.anthropic.com/v1/organizations/rbac_groups?limit=1000" \
    -H 'anthropic-version: 2026-10-21' \
    -H "Authorization: Bearer $ANTHROPIC_API_KEY"
```

Since `1000` is the maximum, a tenant with more groups than that needs further requests, each passing the previous response's `next_page` token as `page`. The RBAC (role-based access control) Groups API works only for Claude Enterprise organizations.